Among the conflicts that the privacy-legal use-case-triage skill tells Claude to catch, one concerns purpose and another concerns user rights. The purpose conflict occurs when the policy says "we use data only for [purpose]" and the activity uses the data for a new purpose without fresh consent or a legitimate interest assessment. The rights conflict occurs when the policy specifies the user rights offered and the activity creates a new data category that the rights process wasn't built for. The skill ships in Anthropic's claude-for-legal GitHub repository.